**How exactly is the 20-character digest for the EFS role names computed, and does the input change when there's no customer profile?**

`RoleDigest` makes the role names of an Enterprise Frontier Safeguards (EFS) CloudFormation stack its own. It is 20 characters, each a digit or a letter from a to f, produced in bash or zsh:

```bash
printf %s 'anthropic-efs:<OrganizationId>:<UserProfileId>/<BucketName>' |
  sha256sum | cut -c1-20
```

When you set a `UserProfileId`, computing it this way is required. Without one, remove `<UserProfileId>` and the colon before it, so the input becomes `anthropic-efs:<OrganizationId>/<BucketName>`, or take the value the Claude Console gives. The digest belongs to one organization id, user profile ID and bucket name; with any other value, Anthropic cannot find the roles.